Two models share the work under the Claude API advisor tool (beta, type `advisor_20260301`). The executor, set in the request's top-level `model`, is the faster and lower-cost of the pair, and it does most of the token generation. The advisor, set in the tool definition's `model`, has higher intelligence and is consulted for planning. A valid example pairs `claude-sonnet-4-6` as executor with `claude-opus-4-8` as advisor: Claude Sonnet 4.6 generates most of the tokens, and Claude Opus 4.8 contributes guidance.